**When latency advice conflicts, or a change looks safe**

Two situations come up while tuning a Claude API application for speed. In one, a change such as prompt caching, streaming or thinking display is meant to leave model capability alone, so testing it seems unnecessary. In the other, general guidance recommends one approach while a particular latency method recommends a different one. Both are handled the same way. The safe-looking setting still gets tested, and the conflict is named and then resolved by measurement. The deciding instrument in each case is the eval.